Suppose a helper from the Text Completions days compares the stop reason against `"max_tokens"` and `"stop_sequence"`. Both comparisons remain valid when the request moves to `client.messages.create()` in the `anthropic` Python SDK 1.x, since those two values carry over. The helper will also meet a string it never handled before. When a Messages reply completes normally, its `stop_reason` holds the new value `"end_turn"`.